An OpenTelemetry tracer provider, once registered by the application, causes the Anthropic Java SDK to emit a span for each request that it sends to the Claude API. A span is the trace record for that single request. The spans can then be delivered to an observability platform; the guide "Set up OpenTelemetry with the Anthropic SDK" covers that step.